**Lab exercise: connect Linear and disable web tools in one call (Claude Managed Agents, Python SDK)**

*Setup.* You have a Claude Managed Agents session object named `session`, and its status is `idle`, meaning the agent has stopped working and awaits input.

*Task.* In a single call, give the session the agent toolset with permission policy `auto`, turn off `web_fetch` and `web_search`, and add a Linear MCP server at `https://mcp.linear.app/sse`.

*Solution.*

```python
client.beta.sessions.update(
    session.id,
    agent={
        "tools": [
            {
                "type": "agent_toolset_20260401",
                "default_config": {"permission_policy": {"type": "auto"}},
                "configs": [
                    {"name": "web_fetch", "enabled": False},
                    {"name": "web_search", "enabled": False},
                ],
            },
            {"type": "mcp_toolset", "mcp_server_name": "linear"},
        ],
        "mcp_servers": [
            {"type": "url", "name": "linear", "url": "https://mcp.linear.app/sse"}
        ],
    },
)
```

*Marking notes.*

1. The method is `client.beta.sessions.update`, and both arrays belong inside the `agent` argument.
2. On the `agent_toolset_20260401` entry, the permission policy sits under `default_config`, while `configs` switches individual tools off by name.
3. Each array fully replaces its predecessor. Any tool or server that the session had before and should keep must be listed again.
4. The call requires an `idle` session, so an answer that starts from `running` must interrupt the session first.

*Follow-up questions.* Does the stored agent now include Linear? It does not: the change is local to this session, and no agent version is created. Can the same call attach a vault, a reference to MCP credentials? It cannot, because `vault_ids` is create-only. The SDK offers the update parameter, yet the API answers "Not yet supported", so vaults have to be attached when the session is created.